A "device" in the iOS Simulator pane of Claude Code Desktop means a simulated iPhone or iPad, not physical hardware. The pane, in public beta on macOS, streams the screen of such a simulated device next to the conversation. Where you manage these simulator devices depends on your Xcode version: use Device Hub on Xcode 27, and use **Window > Devices and Simulators** on Xcode 26 and earlier.